**Q: I came across something called lbo-model in Anthropic's financial-services repo on GitHub. What's it for?**

The lbo-model skill is for completing LBO (Leveraged Buyout) model templates in Excel. It sits under the model-builder agent plugin in the GitHub repository anthropics/financial-services, at `plugins/agent-plugins/model-builder/skills/lbo-model/SKILL.md`. Its intended uses are private equity transactions, deal materials and investment committee presentations. The skill does three jobs: it fills in formulas, it validates calculations, and it applies professional formatting standards that adapt to any template structure. The repository's README cautions that its agents draft analyst work product for review by a qualified professional and that nothing in the repository is investment advice.